Timestamps from a parking-app chatbot puzzle its developer. The pauses between repeated attempts at a failed Claude call vary in length, and one 5xx server error was never attempted again, although the Anthropic Java SDK normally retries that status.

Two response headers can account for both observations. `x-should-retry`, which is `true` or `false`, decides whether to retry when it is present, and the SDK obeys it in place of the status code. A 5xx response with `x-should-retry` set to `false` is therefore left alone. `retry-after` sets how long the SDK waits between attempts; without it, the SDK uses a short exponential backoff.

To inspect a header on an error response, catch `AnthropicServiceException` and call `headers()`:

```java
try {
    client.messages().create(params);
} catch (AnthropicServiceException e) {
    System.out.println(e.headers().values("retry-after"));
}
```